**Q: Checking an assumption: if an AI agent remembers things from one session to the next, that memory brings its own data protection needs?**

It does. Anthropic's Zero Trust for AI agents guide calls this capability context persistence, meaning that an agent maintains memory across sessions. What the agent remembers can include previous interactions, learned preferences and knowledge. The guide describes two effects: this memory makes AI assistants more capable, and it also creates new data protection needs. Context persistence is one of the traits of agentic systems that the guide flags as a security consideration.